**Clearing happens on the server, so how do I tell whether it ran and how much it removed?**

Check `context_management.applied_edits` in the Claude API response. When the beta `clear_tool_uses_20250919` edit fires (it requires `context-management-2025-06-27`), that field reports how many tool uses were cleared and how many tokens were freed.

Because the numbers come back in the response, the effect of each configuration is directly observable. Run your agent with one set of `trigger`, `keep` and `clear_at_least` values, log `applied_edits` on every turn, then change the values and compare. As an example of the scale involved, one firing in the Claude Cookbook's context engineering example (published March 20, 2026) cleared 4 tool results and freed about 163,817 tokens.